A trust, a will or any other estate document has no look-back report, because that report exists only for tax returns that have been filed. When numbers from it go into a client review prep document, each must carry two references, the estate platform (such as Wealth.com) and the tax year, and a number that Claude did not receive may not be recomputed or estimated. These rules come from `/pre-meeting`, a skill that ships in Anthropic's Claude for Financial Advisors plugin.